`agentforce-bot-upgrade` is the skill in the Agentforce ADLC plugin that upgrades Einstein Bots into Agentforce agents, end-to-end and in a single pass. It orchestrates several steps. Among them are generating an Agent Spec for each bot, reconciling the planner across bots, and authoring with `agentforce-generate`, another skill from the same Claude marketplace plugin.